Claude Sonnet 5, a model available through the Claude API, behaves more agentically out of the box than its predecessor, Claude Sonnet 4.6. Two habits show the difference. First, the newer model is quicker to call the tools that a developer gives it. Second, it more readily runs self-verification loops, in which it checks its own work. Both are defaults, so a team moving an agent from Claude Sonnet 4.6 can expect the shift before changing a single line of its prompt.